"Seconds per completed task", measured on an eval, is the figure that decides between Claude models when latency is the goal. Output tokens per task are shown beside it. The whole task is timed because a faster model isn't automatically a faster task: on the Claude API, a candidate that writes many more tokens or takes more calls can lose the lead that its speed gave it.